**Tools step of the developer portal**

The Tools step in the Claude Connectors Directory developer portal syncs tools, prompts, and resources automatically from the connected MCP server. It groups them by whether their annotations declare them read-only or write. Tools that are missing titles or annotations get flagged, and the author must fix them on the server before submitting. Every tool needs a `title` and the applicable `readOnlyHint` or `destructiveHint`.